# Lesson: an export runs in two passes

Claude Enterprise organizations retrieve claude.ai files through the Compliance API by ID. Since chat files, generated files and chat artifacts cannot be listed independently, an exporter gathers IDs in a first pass and downloads in a second. Only the artifacts returned by List code artifacts can be enumerated directly.

The first pass reads Get chat messages. This plain Python function stores each ID with the array that it came from; any of the arrays can be `null`.

```python
def collect(chat):
    for msg in chat["chat_messages"]:
        for f in msg.get("files") or []:
            yield "files", f["id"]
        for g in msg.get("generated_files") or []:
            yield "generated_files", g["id"]
        for a in msg.get("artifacts") or []:
            yield "artifacts", a["version_id"]
```

Project-level uploads are collected from the project attachments endpoint.

In the second pass the recorded origin selects a pair of endpoints, one for content and one for metadata only:

- `files`: Download file content, Get file metadata.
- `generated_files`: Download a Claude-generated file, Get generated-file metadata.
- `artifacts`: Download artifact content, Get artifact metadata.
- `project_file` attachment: the same pair as `files`.
- `project_doc` attachment: Get project document content (plain text), Get project document metadata.

Five origins therefore map onto four pairs, because the two project attachment types go different ways.

The first pass also sets a limit. When a chat continues in a session in the cloud, files that Claude does not give the user remain in the session; a script's intermediate output is an example. Such files show up in neither `files` nor `generated_files`, and no endpoint downloads them, so `collect` is not at fault when they are absent.